**Writing a Windows status line for Claude Code in Bash**

Windows users who prefer Bash to PowerShell can write their Claude Code status line script in Bash, on the condition that Git Bash is installed. Fields can be pulled from the JSON session data on stdin with `grep` and `cut`, and a parameter expansion strips the path down to the folder name:

```bash
input=$(cat)
cwd=$(echo "$input" | grep -o '"cwd":"[^"]*"' | cut -d'"' -f4)
dirname="${cwd##*[/\\]}"
```

The script is then named directly in the `statusLine` setting of settings.json:

```json
{"statusLine": {"type": "command", "command": "~/.claude/statusline.sh"}}
```